The sensitivity analysis in the trade-study-report skill of the Claude for Manufacturing plugin varies a trade study's criterion weights across a plausible range and answers four questions:

1. Does the winner change?
2. At what weighting does it flip?
3. Which criterion is the decision actually sensitive to?
4. Is there an option that never wins under any plausible weighting?

The plausible range means the weightings that a reasonable reviewer would actually consider.